**Time and cost of running the content policy enforcement notebook**

`guide.ipynb`, the notebook of the content policy enforcement cookbook in Anthropic's claude-cookbooks repository, takes about 10 to 15 minutes for a default run and costs on the order of a dollar, according to the cookbook's README. These are approximate figures, and they describe the default configuration, in which the notebook's evaluation cell runs 2 samples per domain. The notebook is also fully executed, so its outputs can be read without running anything.